Resolving identifiers across databases, or pulling aggregated annotation for a gene, variant, compound or disease in one call, is the job of `biothings-database`, a Claude Science skill whose source is BioThings.io (MyGene, MyVariant, MyChem, MyDisease). Looking up a gene by symbol or ID for its RefSeqs, GO terms, genomic location or associated phenotypes, or retrieving in batch, calls for `gene-database`, sourced from NCBI Gene / Datasets. Both are pre-built Python skills in Anthropic's app and work if enabled.